**Q: We have `modelPricing` in Claude Code's managed settings and pricing keys in our Claude Desktop on 3P config. Which wins?**

The Claude Code setting does. A `modelPricing` in Claude Code's managed settings takes priority over all three pricing keys in Claude Desktop on 3P (third-party):

- `inferenceModelPricingEnabled`, which shows an estimated USD cost on the Usage page.
- `inferenceModelPricingMultiplier`, which scales every estimated cost by a number between 0 and 1.
- `inferenceModelPricing`, which replaces Anthropic list price with per-model rates.

All three keys have been available since version 1.37937.0. If the Usage page estimate does not reflect the multiplier or rates you set in the desktop configuration, look for a `modelPricing` in Claude Code's managed settings.